Months ago, an accountant typed his job role when he first opened Claude in Office and later left a written comment with a rating. Updating his team's notes on the tool, he wanted to record where that text had gone.

The answer for Claude for M365 depends on the date. Until September 23, 2026, Anthropic's server sent usage events to Segment, a third-party analytics service. Those events included the text of rating comments and any job role that a user typed during onboarding or in a later survey.

If he entered his role and comment before that date, they were among the content that those events included. That forwarding no longer takes place: usage events go to Anthropic rather than to a third party.